An existing Claude integration may handle a stop, such as `pause_turn` or `max_tokens`, by following steps written for another Claude Platform feature. Those steps are superseded for any request that sends the beta header `resumption-2026-10-08` to turn on resumption. For such a request, the handling of that stop comes from the rules of Resumable Messages, a feature in beta.